A consultant is setting up a warehouse-specific analysis skill for a manufacturing client and worries about handing over a package with a blank header or files that nothing points to. He asks whether anything is checked before delivery.

The data-context-extractor skill, which Anthropic publishes in the data plugin of its anthropics/knowledge-work-plugins repository, ends with a Quality Checklist that Claude is told to verify before delivering a generated skill. Two items address his concern:

```
- [ ] SKILL.md has complete frontmatter (name, description)
- [ ] Reference files are linked from SKILL.md navigation section
```

Frontmatter is the header block at the top of SKILL.md, the skill's main file, and it counts as complete when it has both a name and a description. The second item means that files in the `references/` folder should be linked from the navigation section of SKILL.md.